**Which options work without asking anyone?**

Lucía is building a birdwatching log over a weekend and wants it working in Claude by Sunday, with no emails to send and no approval to wait for. Her project is a remote MCP server, which people use in Claude as a connector, and Claude supports three authentication types for such servers by default:

- `oauth_dcr`: OAuth 2.0 with Dynamic Client Registration (RFC 7591)
- `oauth_cimd`: OAuth 2.0 with a Client ID Metadata Document
- `none`: an authless server, which accepts requests from anyone who has its URL

A public species lookup could run as `none`. Personal sighting lists need each birder to sign in with their own account, so Lucía picks one of the two OAuth types. By contrast, the `custom_connection` type requires contacting `mcp-review@anthropic.com`.